All afternoon, a developer at a real-estate photography studio has tested against a staging endpoint, with its address and a token exported in his shell. He now opens the same shell to upgrade the studio's caption-writing agents, whose stack uses an extra Compose file and a custom project name.

That terminal needs preparing first. Before running Compose commands for a self-hosted Claude Managed Agents upgrade, clear three variables, or Compose passes their values to the server, which uses them for model calls:

```bash
unset ANTHROPIC_BASE_URL ANTHROPIC_API_KEY ANTHROPIC_AUTH_TOKEN
```

Because the stack has extra files, he lists every one in `COMPOSE_FILE`, including `docker-compose.yml` and any `docker-compose.override.yml`:

```bash
export COMPOSE_FILE=docker-compose.yml:docker-compose.egress.yml
```

Because the project name is custom, he also exports it as `COMPOSE_PROJECT_NAME`. Stacks with no extra files or custom name skip those two exports.